**Corp Dev and IB/M&A Tear Sheets Compared**

The tear-sheet skill of the S&P Global plugin, published in Anthropic's financial-services GitHub repository, writes company profiles for different audiences. Its Corporate Development (Corp Dev) reference describes itself partly by contrast with the IB/M&A profile.

| | IB/M&A profile | Corp Dev tear sheet |
|---|---|---|
| Nature | A strategic story for a pitch | An analytical document on strategic fit |
| "Strategic Relevance" line | Not included | Included in the header |

Strategic fit means the ways in which the target's products, customers, technology and operations overlap with or complement those of the acquirer. Corp Dev readers need no introduction to their own company, and they ask "should we buy this, and what would integration look like?"

The two headers are similar. In the Corp Dev version the fields are company name, ticker and exchange (omitted for a private company), HQ location, founded date and employees, enterprise value (market cap for a public company, latest valuation for a private one), ownership type such as public, PE-backed or founder-led, and Strategic Relevance.

That last field is one data-based sentence explaining why an acquirer would find the target attractive, written neutrally and framed around what the acquirer gets. The skill's good example reads: "Dominant position in commodity price benchmarks with regulatory moat and 70%+ gross margins — a capital-light, high-barrier data asset." Its bad example, which it calls a press release, is "The world's leading provider of financial data and analytics."

Research and development spending also carries extra weight. The Corp Dev financials query includes R&D expense, which the skill treats as especially important because these teams want to understand the target's investment in intellectual property.